Members of a climbing-gym cooperative are voting on a route-recommendation chatbot built on the Claude API. Before the vote, they ask the developer whether it is a flat subscription, what currency it is paid in, and how they can watch spending. He had been planning a home-made log just to answer the last question.

Anthropic bases Claude API billing on actual monthly usage, so a busy month costs more than a quiet one. All payments are in USD. Credit card and invoicing options are available: standard accounts can pay with major credit cards, and enterprise customers can arrange invoicing.

For watching consumption, usage tracking is available in the Claude Console at https://platform.claude.com/. The developer can check the chatbot's usage there and report it to the members each month.